**How to use `exec`, `logs` and `describe` on a Helm MCP tunnel**

Three `kubectl` subcommands do most of the diagnostic work on a Claude Enterprise MCP tunnel installed with Helm. The examples use the name `mcp-tunnel`; an install with another install name substitutes its own. Research preview tunnels need release 3.0.0 or later for these steps.

**`exec` tests a tunnel client that never connects.** Pick a pod that isn't Ready but has the status `Running`, and run the client's `doctor` command:

```bash
kubectl -n mcp-tunnel exec <pod> -c tunnel-client -- \
  /tunnel-client doctor --config /etc/tunnel-client/config/tunnel-client-config.yaml
```

That config path belongs to Helm. Docker Compose uses `/etc/tunnel-client/config.yaml`. When the DNS or TCP check fails, set your firewall rules beside the stack's outbound connections and compare them. When the output or the client's log includes an error message, find it in the tunnel client errors.

**`logs` explains crashes and failed setup.** For a new pod in `CrashLoopBackOff`, add `--previous` and read both containers:

```bash
kubectl -n mcp-tunnel logs <pod> -c tunnel-client --previous
kubectl -n mcp-tunnel logs <pod> -c mcp-proxy --previous
```

The error names a value. Correct it and apply the change. For an install that ended in a hook error, the target is the setup Job:

```bash
kubectl -n mcp-tunnel logs job/mcp-tunnel-setup
```

Look the message up in the setup errors, correct it, and run setup again. Throughout, keep the `mcp-tunnel` Secret and its namespace, since the Secret can hold a certificate authority (CA) that is already on the tunnel.

**`describe` covers a setup pod that never started.** Run `kubectl -n mcp-tunnel describe pod <pod>` on the Job's pod, correct what it names, and then run setup again.